Birdwatchers upload photos to a field-guide app, and the plan for its next C# release is ambitious. Claude should look at the picture, draw on passages retrieved from the app's species database, and point to where each claim came from. The app also needs to slip in new system instructions partway through a chat and read or set HTTP headers. The developer wonders how much of this forces a switch to the beta client.

None of it does. Vision, citations, search results, mid-conversation system messages, and request and response headers are all non-beta in the Claude API C# SDK and work through `client.Messages.*`. The app keeps `using Anthropic.Models.Messages;` and the `MessageCreateParams` defined there. A second `MessageCreateParams` exists in `Anthropic.Models.Beta.Messages`, but it matches the `client.Beta.Messages.*` path, which these features do not need.